**For single-reply guidance like "three bullets max, just this once", I add a system message and strip it out on the next request. Is there a better pattern?**

Yes: send it as a turn-scoped system message from the start and leave it in `messages`. With `clear_at: "next_user_message"`, the text renders only until a later user message exists, and then it costs no input tokens. Stripping a sent message invalidates the prompt cache from that point, and on models with preserved thinking the request can get a 400 error. The feature is in beta in the Claude Messages API. In the Python SDK:

```python
client = anthropic.Anthropic()

response = client.beta.messages.create(
    model="claude-opus-5-6",
    max_tokens=4096,
    messages=[
        {"role": "user", "content": "Summarize the release plan."},
        {
            "role": "system",
            "clear_at": "next_user_message",
            "content": "Answer in three bullets at most.",
        },
    ],
    betas=["mid-conversation-system-clear-at-2026-08-21"],
)
```